Everything a bakery point-of-sale vendor's agent needs is inside one repository. It should edit code, run `git` and open pull requests, and it has no reason to browse the web.

In Claude Managed Agents, the built-in agent toolset can be listed next to the GitHub `mcp_toolset`, with individual tools switched off. This Python SDK definition uses model `claude-opus-5-6`:

```python
agent = client.beta.agents.create(
    name="GitHub Agent",
    model="claude-opus-5-6",
    mcp_servers=[{
        "type": "url",
        "name": "github",
        "url": "https://api.githubcopilot.com/mcp/",
    }],
    tools=[
        {
            "type": "agent_toolset_20260401",
            "default_config": {"enabled": True, "permission_policy": {"type": "auto"}},
            "configs": [
                {"name": "web_fetch", "enabled": False},
                {"name": "web_search", "enabled": False},
            ],
        },
        {"type": "mcp_toolset", "mcp_server_name": "github"},
    ],
)
```

`default_config` enables the toolset by default with an `auto` permission policy. The `configs` entries override that default for `web_fetch` and `web_search` and turn both off. The `mcp_toolset` entry supplies the GitHub tools, including `create_pull_request`.